An instructor wants to teach Money & Banking a month earlier but fears breaking something later in the term. His usual method is tracing consequences with a pencil on a printout. If Claude has already drawn a dependency map of his attached syllabus, a graph of which topics are prerequisites for which, he can test the reorder before committing to it. He names the move in a follow-up message:

```
Redraw the map with Money & Banking in Week 4 instead of Week 8. Show me what downstream topics lose a prereq.
```

Claude redraws the map, and any topic that loses a prerequisite lights up. He can then keep the move or name a different one.